Server tools in the Claude API, the tools Anthropic runs such as web search, web fetch and code execution, all support batch processing. Three workloads are common in batches. The first enriches a dataset with information taken from the web, the second checks a large set of documents against current sources, and the third runs analysis code over many files.